# True or false: wrapped MCP tools in self-hosted sandboxes

Test these statements about Claude Managed Agents (beta), where a self-hosted sandbox worker can act as MCP client and serve a server's tools as custom tools.

**1. The MCP connector can use any server that the sandbox can reach.**
False. The connector connects from Anthropic's side, so Anthropic must be able to reach the server's HTTP endpoint, with or without an MCP tunnel in between.

**2. This Python function returns a correctly shaped custom tool declaration.**

```python
def to_custom_tool(tool: types.Tool) -> BetaManagedAgentsCustomToolParams:
    return {
        "type": "custom",
        "name": tool.name,
        "description": tool.description or tool.name,
        "input_schema": cast(Any, tool.inputSchema),
    }
```

True. The input is `mcp.types.Tool`, the return type comes from `anthropic.types.beta`, and the `cast` passes the schema dictionary to the typed parameter unchanged.

**3. Tools declared by that function keep the MCP toolset's `always_ask` default.**
False. The function sets no `permission_policy`, and a custom tool's default is `always_allow`. Add a policy to every tool. Java and PHP name the field `permissionPolicy`; C# and Go name it `PermissionPolicy`.

**4. A hung MCP call must leave the tool call stalled.**
False. Give the worker's MCP client a read timeout and the hang turns into an error result. In Python:

```python
ClientSession(read, write, read_timeout_seconds=timedelta(seconds=60))
```

Here `timedelta` comes from `datetime`, `ClientSession` comes from `mcp`, and `read` and `write` are yielded by `streamable_http_client(MCP_SERVER_URL)`.